**`mcp_servers`, `skills`, `tools` and `system` overrides on Amazon Bedrock**

`mcp_servers` (maximum 20), `skills` (skills folders, maximum 20) and `tools` (maximum 256) are full replacements inside an `agent_with_overrides` object, which changes a Claude Managed Agents agent for one Amazon Bedrock session (beta). The array you send becomes the whole list. An empty array or null clears the list, and an omitted field preserves the agent's value. `system` accepts up to 100,000 characters, is cleared by null and is preserved when omitted. This example clears the MCP servers and the system prompt and keeps the skills and tools:

```json
"agent": {
  "type": "agent_with_overrides",
  "id": "<agent ID>",
  "mcp_servers": [],
  "system": null
}
```